A student new to Claude Code notices that the little sun above her prompt has turned into an umbrella, and she wants to know what changed. The symbol comes from Token Weather, a mod in the anthropics/claude-code-playground repository that describes how full the context window is as a weather forecast. It has five levels:

| Used | Forecast |
|---|---|
| under 25% | ☀ Clear |
| 25–49% | ☁ Cloudy |
| 50–74% | ☂ Showers |
| 75–89% | ☇ Storm |
| 90% up | ↯ Compact soon |

Her umbrella is Showers, so the session has used between 50% and 74% of the window. At 75% the band will switch to Storm, and from 90% upward it will read Compact soon. The percentage behind these levels is measured against the full context window.